**New to MCP here. What headers does my client have to add when it calls a tool over HTTP?**

SEP-2243 (created 2026-02-04, Final), the Model Context Protocol proposal on HTTP headers for the Streamable HTTP transport, lists what a client MUST do when it constructs a `tools/call` request:

1. Read the standard header values from the request body, such as `method`, `params.name` and `params.uri`.
2. Add `Mcp-Method`, plus `Mcp-Name` if applicable.
3. Look through the tool's `inputSchema` for properties marked `x-mcp-header` and extract each parameter's value.
4. Encode each value, using Base64 when it is unsafe as plain ASCII.
5. Add an `Mcp-Param-{Name}: {Value}` header.

A call to `execute_sql` with `region` annotated as `Region` yields:

```http
Mcp-Method: tools/call
Mcp-Name: execute_sql
Mcp-Param-Region: us-west1
```

Check the current MCP specification for later revisions.